**Which characters can a custom telemetry attribute contain in Claude Code?**

A custom label on Claude Code telemetry has to stay within US-ASCII. Whitespace, control characters, semicolons, backslashes, double quotes and commas are all outside the allowed set. Each label takes the form key=value, and a comma sits between one pair and the next. These rules govern the OpenTelemetry variable `OTEL_RESOURCE_ATTRIBUTES`, which organizations use to tell teams or departments apart in exported data.

```bash
export OTEL_RESOURCE_ATTRIBUTES="department=engineering,cost_center=eng-123"
```